`stop_reason: "refusal"` marks a Claude API response in which Claude declined a request for safety reasons. Structured outputs do not remove Claude's safety and helpfulness properties, so this can occur with a schema in place. The status code is 200, and the tokens generated are billed. Because the refusal message takes precedence over schema constraints, the output might not match the schema.